`retrieve()` on `client.organization` is the Python SDK call for the organization info endpoint of Claude Platform's Admin API. The returned object exposes `id` and `name`. With an `org:admin` access token exported, the default client picks it up from `ANTHROPIC_AUTH_TOKEN`, so the constructor takes no arguments. `ANTHROPIC_API_KEY` must be unset, because the SDK uses the key while that variable is set.

```python
client = anthropic.Anthropic()

organization = client.organization.retrieve()

print(f"id: {organization.id}")
print(f"name: {organization.name}")
```